**Q: I figured the rate limit ID for the Claude Opus 5.5 group was a global constant, so I put it in a shared config for all our Claude organizations. Safe?**

It isn't safe. These IDs differ among organizations, so look them up separately in each organization you manage.

The `rate_limit_id` in `POST /v1/organizations/workspaces/{workspace_id}/rate_limits/{rate_limit_id}` can come from either list endpoint of the Rate Limits API. On the organization endpoint it is the `id` of the group's entry, and on the workspace list endpoint it is the entry's `rate_limit_id`. In Python, the organization lookup looks like this:

```python
import anthropic

client = anthropic.Anthropic()

for entry in client.organization.rate_limits.list(model="claude-opus-5-5"):
    print(entry.id)
```

Take the entry's own `id`, such as `rlt_01NwFawrTvAijwqn8AjKVBPS`, and not the nested `group.id`.